Anthropic's "Complete Guide to Building Skills for Claude" names three audiences. The first is developers who want Claude to follow specific workflows consistently. The second is power users who want Claude to follow specific workflows. The third is teams looking to standardize how Claude works across their organization. The guide's subject, the skill, is a folder of instructions that teaches Claude how to handle a task or workflow.